**Q: Why would a small business owner need a lender's worker survey? What do they get out of it?**

Most of the owners served by Pacific Community Ventures (PCV), a mission-driven community lender, run small businesses without the HR teams that larger companies rely on to hear their people. PCV's worker surveys, collected with its Claude-powered voice tool AIKKA, give these owners another way to hear from staff. According to Anthropic's case study, PCV packages the workers' responses, with names stripped out, into feedback loops around retention and satisfaction. Owners receive the result in a form they can act on. The case study describes this kind of synthesized, anonymized feedback as a practice often out of reach for small business owners.